**Q: The Avanquest PDF API Extension is only a format converter, right?**

No, conversion is one of five areas that its Claude marketplace listing names. The listing describes the Avanquest PDF API Extension as an "MCP server for the Avanquest PDF API, offering scalable tools for PDF conversion, merging, compression, splitting, and advanced document processing automation." An MCP (Model Context Protocol) server supplies tools that Claude can call, and this one supplies them to Claude Desktop. Beyond converting files, it has `pdf_merge` for combining PDFs, `pdf_compress` for compression and `pdf_split` for dividing a file. The word "scalable" is the listing's own description of the tools.